Finding, reading, adding and changing contacts from Claude is covered by a group of tools in an accounting plugin on the Claude marketplace. Four of the names concern looking contacts up, including one for contact signals, and two concern creating or updating a contact:

```
list_contacts
search_contacts
get_contact
get_contact_signals
create_contact
update_contact
```

All six appear in the tool list published for the Jaz Accounting plugin.